Nadia hands a long refactoring job to a coding session on her company's servers and goes to lunch. She comes back to find it paused and waiting for her approval, even though she selected **Auto** in the mode dropdown.

Her session runs on a runner in a Claude Code self-hosted environment, which serves cloud sessions inside the company network and is in public beta on Team and Enterprise plans. One possible cause is that auto mode's server-side classifier review isn't reaching the session. Without that review, a session in auto mode can stop to ask for approval, have actions denied, or fall back to classifier requests that some accounts are billed for.

Her operator can find out by running a test session and searching the runner's log for `auto mode server check`. The check requires Claude Code v2.1.341 or later on the runner and in the session.